After the loop that reads Security posture activities has saved a fresh attestation event, the next run should leave the stored copy as the only one. The activity is still inside the 4-hour window that every run requests from the Compliance API Activity Feed, so the API returns it again and the loop has to recognize and skip it. A second stored copy means the skip is broken. A second run that adds no duplicate confirms deduplication on the activity's `id`.